The Fullstory connector for Claude lists ten tools whose names begin with build or compute. The six build tools are `build_dashboard`, `build_funnel`, `build_journey`, `build_metric`, `build_multi_metric` and `build_segment`. The four compute tools are `compute_dashboard`, `compute_funnel`, `compute_journey` and `compute_metric`. All ten appear in the connector's tool list on the Claude marketplace.